**Q: Most of my spend is thinking and tool calls, and my eval passes comfortably. Jump straight to the smallest model?**

Go more gradually. When thinking and tool calls dominate your Claude API cost and the eval has headroom, lower effort first. Effort is set in the request, as in these Python parameters:

```python
"output_config": {"effort": "medium"},
```

If the eval still has room after that, drop one model tier and re-sweep effort, meaning you test the effort levels again on the new model. Both moves are always a direct capability trade, so step down one notch at a time and rerun the eval after each step.